The developer of a legal research assistant generates the JSON that reports investigation results to Anthropic. To be helpful, he adds `reviewer` and `notes` keys and writes the version as the string `"1"`.

Both choices break the file. In Enterprise Frontier Safeguards (beta) on Claude Platform, the response file that answers a Safety Case (Anthropic's request to investigate messages) has four required fields:

- `schema_version`: only the number `1` is accepted
- `case_id`: the Safety Case's ID
- `submitted_at`: an ISO 8601 time with an offset, such as `Z`
- `determination`: `violation` or `no_violation`, for the whole case

Only `policy_categories` and `verdicts` may be added. Any other field makes the file invalid, so notes belong elsewhere. A minimal valid file:

```json
{
  "schema_version": 1,
  "case_id": "rvc_01Hq3Zt8KpWv5NcR2yLbXs7D",
  "submitted_at": "2026-11-25T16:02:10Z",
  "determination": "no_violation"
}
```